Sofia's browser test takes many scripted clicks to reach the thing she cares about: it types a server address, connects, finds the tool, fills in arguments and presses a button. She would like to land on the tool's rendered panel in a single navigation.

The web MCP Inspector offers a deep link for MCP Apps, the tools that carry a UI widget. With the Inspector running on `127.0.0.1:6274`, one URL leads to the rendered widget:

```
http://127.0.0.1:6274/?serverUrl=<encoded url>&transport=http&autoConnect=<TOKEN>&openApp=<tool>&appArgs=<base64url(JSON)>&autoOpen=<TOKEN>
```

The `appArgs` parameter holds the tool's arguments as base64url-encoded JSON. Both `autoConnect` and `autoOpen` must equal the session token, which Sofia can pin at launch with `MCP_INSPECTOR_API_TOKEN`. The token is required twice because `autoOpen` fires a tool call straight from the URL and therefore needs the same gate as `autoConnect`.